A logistics startup continues long route-planning conversations in bulk every evening. Someone on the team suspects that their storage layer rewrites earlier messages, and they want any altered conversation to fail visibly instead of coming back with an answer.

The Message Batches API offers a strict setting for this. Claude's thinking blocks go through a prefix check, which a block fails if content ahead of it changed after it was produced. When a batch item sets `prefix_mismatch_behavior` to `"error"`, a failing block makes that item resolve as `errored`. This value belongs in the item's `params.thinking`:

```json
{
  "type": "adaptive",
  "block_binding": {
    "prefix_mismatch_behavior": "error"
  }
}
```

With the field unset, the item never gets the "bound to a different conversation" 400 error. The API would drop the invalid blocks, or on some models could let them through, and the team would see no failure.